A security engineer named Wen lists the listening ports on a colleague's laptop and finds VS Code holding a high-numbered port without encryption. Wen wants to fix the port number and ask why there is no TLS.

The listener is the `ide` MCP server, which the Claude Code VS Code extension runs so that the Claude Code CLI can connect to the editor. It binds to `127.0.0.1` on a random port in the range 10000–65535. The port is not configurable, so Wen can't pin it.

The transport is unencrypted `ws://`. TLS would not add protection here: the socket is loopback-only, and any process that could capture the traffic can also read the server's auth token from its lock file. Wen records the loopback address, the port range and that reasoning in the review notes.